**Grep search patterns for large reference files**

Grep search patterns belong in a skill's SKILL.md whenever the skill's reference files are large. This is a best practice from the skill-creator guide, whose original text is kept in the plugin-dev plugin of the anthropics/claude-plugins-official repository. Reference files are the documents in a skill's `references/` directory that Claude loads into context as needed, and the guide defines large as more than 10k words.